After trimming early captures from a long session, a ski resort's lift-maintenance logging agent gets a 400 error on its next request. The agent uses Claude's computer use tool on a model with preserved thinking, and everything except the images was left in place.

What remained is the problem. On such a model, removing a screenshot invalidates every later thinking block already in the history, and a request that includes those blocks can get a 400 error. On-demand compaction, in beta, is the recommended way to shorten history on these models. If the resort can't use compaction, it should prune several screenshots at a time and drop the invalid thinking blocks as well. That carries a cost: the model continues without the dropped reasoning, which can mean more output tokens.